# Decision guide: will this change make users restart?

This guide covers managed MCP servers, the connectors that administrators deploy in Claude Desktop on 3P, for users on Claude Desktop 20.24353.0 or later. On those versions, adding, changing, or removing a remote server normally needs no restart, because the running app applies the change at its next check of the configuration. Expect a restart request if you answer yes to any of these questions:

1. Is this the first server you are adding, or the last one you are removing?
2. Is the server built in or local (`stdio`), does it run a helper script, does it have the `policy-only` transport, or does it replace web search or Web Fetch?
3. Are you setting a tool to `ask` or `blocked`, removing such a rule, or adding or removing a server that has one?
4. Are you removing a server, or changing its `url` or `name`, while `orgPluginSettings` is set or any server has an `ask` or `blocked` rule?
5. Are you changing `toolTimeoutSec`, or another setting that needs a restart?

## What holds while the restart is pending

A tool that you set to `blocked` is already unavailable to Claude. So is a removed server, unless it replaces web search or Web Fetch, or unless it was your last server and another setting changed along with it.

## If you only want a new label

Leave `name` alone and set `displayName` (**Display name**) in the entry. Users on 20.24353.0 or later see the new label and keep both their sign-ins and their choices for the server's tools. Rules that refer to the server continue to use `name`, which is also what earlier versions display.